Anthropic's Compliance API can remove one specific file as well as a whole chat. Delete chat takes a chat away with all its associated messages and files, while a narrower request targets a single file by its `claude_file_id`. That removal is permanent, and as a destructive operation it offers no way back. The endpoint for it is Delete file:

```http
DELETE /v1/compliance/apps/chats/files/{claude_file_id}
```